**I'm about to publish a Claude Code plugin that depends on Node.js packages. Must I write my own `npm install` step for users?**

Possibly not. When a plugin is installed from a marketplace, Claude Code automatically installs its eligible Node.js package dependencies as it caches the plugin.

Two conditions limit this. The behavior applies to marketplace-installed plugins, and it covers only dependencies that are eligible. If your plugin falls outside those conditions and you do need your own install step, put the packages in `${CLAUDE_PLUGIN_DATA}`, the plugin directory that survives updates. A `SessionStart` hook in `hooks/hooks.json` can run `npm install` there.